# Worked example: recovering from `Plugin directory does not exist` in Claude Code

Priya is partway through a Claude Code session when a hook from one of her plugins reports `Failed to run: Plugin directory does not exist: <path>`. The hook did not run. The folder that her session loaded the plugin's hooks from has disappeared from disk.

She first confirms which message she has. `Plugin directory not found at path: <path>` looks similar but concerns a marketplace entry, a listing in one of the catalogs that Claude Code installs plugins from. Hers says "does not exist", so it is the hook failure.

Rather than reinstall, she types this at the Claude Code prompt:

```text
/reload-plugins
```

That is the first move even if the error suggests reinstalling, since a reload reads the hooks from wherever the plugin currently lives.

The output ends with `Run /reload-plugins --force to apply.` Priya triggers the same event again and sees no failure, but she does not take that as success. Claude Code displays this failure once per session for each hook event and command, so a still-broken hook goes quiet too. The line she got means that nothing reloaded and the hooks keep failing. She runs:

```text
/reload-plugins --force
```

This time the output shows `Reloaded:` with no errors line, which tells her the plugin's hooks have stopped pointing at the missing directory.

A third result was possible. Had she seen `N errors during load. Run /plugin for details.`, she would have opened the **Errors** tab in `/plugin` and handled the message listed there.